**Q: Core code intelligence features in the Ruby LSP plugin for Claude Code?**

The Claude marketplace listing for Ruby LSP leads with five: go-to-definition, hover documentation, code completion, signature help and diagnostics. Go-to-definition jumps to where a method or class is defined. Hover documentation shows the docs for a symbol, code completion suggests what to type next, signature help shows a method's parameters, and diagnostics report problems in the code.

These features come from the Ruby Language Server, which the plugin integrates into Claude Code and which is built on Shopify's open-source Ruby LSP implementation. They are offered for `.rb`, `.rake`, `.gemspec`, `.ru` and `.erb` files.